**We keep separate debug and release configurations for our Swift app. What should Claude's `auth:` value be in each?**

In Claude for Foundation Models, the beta Swift package that plugs Claude into Apple's Foundation Models framework on the OS 27 betas, give the debug build a Developer API key scoped to one workspace:

```swift
ClaudeLanguageModel(name: .sonnet5, auth: .apiKey("YOUR_API_KEY"))
```

A release build that goes through your own back end uses `.proxied(headers:)`:

```swift
ClaudeLanguageModel(
  name: .sonnet5,
  auth: .proxied(headers: ["X-App-Token": "..."]),
  baseURL: URL(string: "https://api.example.com/claude")!
)
```

App Attest, where Apple's service proves the app is genuine, is the other option for release. Never ship `.apiKey`: anyone can pull the key out of a distributed app and send requests that are billed to your account.